An attorney at a mid-sized company has just read an amended regulation and needs to know which of the company's written policies it touches. He also has a list somewhere of older mismatches that were flagged and may never have been fixed.

Two agents in the `regulatory-legal` plugin of Anthropic's Claude for Legal repository handle these tasks. Policy Diff compares a specific regulatory change against the indexed policy library. Gap Tracker keeps the open gaps, meaning the items that have been flagged and are not yet closed.

```
/regulatory-legal:policy-diff
/regulatory-legal:gaps
```

He runs the first command for the new amendment and the second to see what remains outstanding. The plugin installs in Claude Cowork or Claude Code, and its output is a draft for attorney review rather than a legal conclusion.